A team building a project-status bot wants Claude to read tickets from their issue tracker. The tracker's vendor already hosts an MCP server, a remote service that offers the tracker's tools. The team has started writing a relay program to sit between that server and Claude.

The MCP connector is the Claude API feature for this case. It allows a developer to connect to remote MCP servers directly from the Messages API, so the connection is made from the same API the bot already uses to talk to Claude.

Anthropic launched the MCP connector in beta on May 22, 2025. It is described for remote servers, which matches the vendor-hosted server here.